**Counting results: three Claude tool calls, one failure, three answers**

If a Claude API response contains three `tool_use` blocks and the second tool throws an exception, the `user` message that replies still carries three `tool_result` blocks. The failed call is flagged rather than dropped, and the same flag covers calls that were invalid to begin with:

```json
{
  "type": "tool_result",
  "tool_use_id": "toolu_01A09q90qw90lq917835lq9",
  "is_error": true
}
```

The flag is the optional `is_error` field, given the value `true` on that call's result.